# Meeting notes: do we need a second HTTP library for Claude?

**Proposal.** Ines suggested adding a separate HTTP library next to the Anthropic Rust SDK. Her reasons were to reach Claude API features that the SDK has no types or methods for, and to print the status code of our requests.

**Untyped features.** Devraj listed what the SDK already offers for each kind of gap:

| What the SDK lacks | What to use |
| --- | --- |
| A request parameter | `extra_field()` on the params |
| A response field | `serde_json::to_value(&message)?` |
| An endpoint | `get()`, `post()` or another HTTP method of the client |

He demonstrated the endpoint case with a made-up path. The call posts a JSON body and returns the response as a `Value`:

```rust
let body = json!({ "name": "my-widget" });
let widget: Value = client.post("/v1/widgets").json_body(&body).await?;
```

**Status codes.** Ines's second need is met by middleware, the SDK's way to run our code around each request. The closure forwards the request with `next.run(request)`, prints the status, and returns the response:

```rust
let log = middleware::from_fn(async |request, next| {
    let response = next.run(request).await?;
    println!("{}", response.status());
    Ok(response)
});
let client = ClientBuilder::from_env().middleware(log).build()?;
```

**Risk raised.** The Rust SDK is in beta, and its minor releases before version 1.0 can include breaking changes. We agreed to review these call sites at each upgrade.

**Decision.** We will not add a second library. Ines will add the logging middleware, and Devraj will keep a list of the places where we use `extra_field()`, JSON lookups or the client's HTTP methods.